**The HIPAA compliance card in our Claude Console has a greyed-out Enable button, and an admin at our sister organization sees no card at all. Same fix for both?**

These cases go to different places. When an organization admin sees the **HIPAA compliance** card but the **Enable** button is disabled, the contact is Anthropic support or the account team.

A missing card depends on the cause. If the company confirmed that the organization doesn't process protected health information (PHI), the Console hides the card, and PHI workloads need a separate organization. If the admin can't see the card for another reason, they should contact the Anthropic sales team. Anthropic then executes the Business Associate Agreement (BAA) and enables HIPAA readiness for that organization.